Standard cyber safeguards on every request and no access to the program's Claude Mythos models: that is the result for a workspace on Legacy ZDR when no data retention exemption covers the Cyber Verification Program. Having previously been on Enterprise Frontier Safeguards (EFS), which is in beta, doesn't change the outcome after a move to Legacy ZDR. The missing exemption is the authorization Anthropic gives for Claude Fable or Claude Mythos models under Legacy ZDR.